**Do uploaded Skills run somewhere more restricted than Anthropic's own?** *I assumed first-party Agent Skills get a different runtime from third-party ones.*

They share one execution environment. In the Claude Messages API, an Anthropic Skill and a custom Skill both require the code execution tool, both are declared through the same `container` structure, and both run in the code execution environment. Compare two entries:

```python
{"type": "anthropic", "skill_id": "docx", "version": "latest"}
{"type": "custom", "skill_id": "skill_01AbCdEfGhIjKlMnOpQrStUv", "version": "latest"}
```

The keys match, and only the values change. What distinguishes the two kinds is origin and management: Anthropic pre-builds and maintains its Skills, while you upload and manage custom ones through the Skills API.